**What the three reminder tools let Claude do**

The custom tools "get the current date time", "add duration to date time" and "set a reminder", built in the Claude Academy course "Claude with Google Cloud's Vertex AI", let Claude handle natural language requests about reminders and convert them into actual scheduled notifications. With all three in place, a plainly worded message such as "Set a reminder for my doctor's appointment. It's a week from Thursday" can end in a real reminder.